A founder of a three-person software startup writes code with Claude Code and wants to learn how to have it keep working on a job in repeated passes. Her calendar is full, so she needs something she can watch whenever she finds a free hour.

Anthropic's webinar "Startup Builds: Getting Started with Loops" fits that need. Its subject is loops in Claude Code, and it is listed on claude.com as an on-demand webinar, so she does not have to attend at a fixed time. The featured speaker is Mark Nowicki of Anthropic's Applied AI team. She can find it among the webinars on claude.com at https://claude.com/resources/webinars/startup-builds-getting-started-with-loops.